When an admin saves a new retention policy, the Claude Compliance API Activity Feed captures it as a `data_retention_periods` update inside `claude_organization_settings_updated`, a type that records saved setting changes. The most recent such activity may not describe today's configuration, since Anthropic can change a default without any activity being written. For the value in force now, call Get effective organization settings.